**Glossary: terms in the fine print of Anthropic's "Optimizing for cost and intelligence" guide**

These entries cover vocabulary that appears in the notes to the Claude Platform cost measurements.

**GDPval.** A benchmark from OpenAI, described in the 2025 paper "GDPval: Evaluating AI Model Performance on Real-World Economically Valuable Tasks." Its tasks call for knowledge-work deliverables, and each deliverable is graded against a task rubric. Anthropic ran 210 tasks of the released gold set on August 2, 2026, with a single attempt per task. The grader was a Claude model, so the absolute scores may not match published GDPval results.

**List price.** The basis for cost figures. Unless a note says otherwise, a cost is in US dollars at the list prices that applied when that benchmark ran.

**Notional USD.** A chart label. It marks a cost that was calculated by pricing each request's token counts at those rates. Such a chart does not report invoices.

**Recall check.** A test for signs that a model is reproducing benchmark tasks it saw in training. The guide describes one for SWE-bench Pro.

**SWE-bench Pro.** A benchmark from Scale AI, presented in 2025 under the title "SWE-Bench Pro: Can AI Agents Solve Long-Horizon Software Engineering Tasks?"

**WideSearch.** A benchmark of broad web research from Wong et al., "WideSearch: Benchmarking Agentic Broad Info-Seeking," 2025. The answer to a task is a table with many rows, and the grade reflects the table's completeness and accuracy. Anthropic's effort measurements on WideSearch covered 200 problems with 3 runs per configuration and took place on August 1 to 2, 2026.